**What are the package names for the Claude Agent SDK?**

*I know it exists for both TypeScript and Python, but I want to be sure I'm installing the right thing. Is the name the same in both ecosystems?*

The names are close but not identical. For TypeScript, the Claude Agent SDK is the npm package `@anthropic-ai/claude-agent-sdk`, which carries the `@anthropic-ai/` scope. For Python, the package is `claude-agent-sdk`, with no prefix.

```bash
# TypeScript
npm install @anthropic-ai/claude-agent-sdk

# Python, with pip
pip install claude-agent-sdk

# Python, with uv
uv add claude-agent-sdk
```

Install only the one for your language. In code, TypeScript imports from `"@anthropic-ai/claude-agent-sdk"`, while Python imports from `claude_agent_sdk`, written with underscores instead of hyphens.